**Checks work for a personal helper but not for the cloned one**

On her first week at a game studio, Sofia clones the team repository, which ships a Claude Code helper with a script that screens shell commands. The script never runs. A similar helper she keeps in her home directory screens commands without trouble.

The difference is workspace trust. Both helpers are subagents with frontmatter hooks, meaning hooks defined in the subagent's markdown file. A project-level subagent's frontmatter hooks run only after you accept the workspace trust dialog for the folder that contains the agent file. Hooks from user-level subagents in `~/.claude/agents/` run without this step, and so do hooks from definitions passed with `--agents`.

Sofia accepts the trust dialog for the folder holding the team's agent file. Having trusted a parent folder isn't enough for these hooks.